**Code review question: a teammate wrote `model="claude-sonnet-5-6"` against Claude Platform on AWS. Looks incomplete to me. Shouldn't an AWS model ID name the provider?**

Your teammate has it right. Claude Platform on AWS, the Anthropic-operated service reached through AWS infrastructure, takes the plain first-party model strings with no provider prefix. Both `claude-sonnet-5-6` and `claude-opus-5-6` are complete IDs there. In Python:

```python
from anthropic import AnthropicAWS

client = AnthropicAWS()
client.messages.create(
    model="claude-sonnet-5-6",
    max_tokens=1024,
    messages=[{"role": "user", "content": "Name three sorting algorithms."}],
)
```

The form you remember, an ID beginning with `anthropic.`, belongs to Amazon Bedrock, which is a different, partner-operated service. Don't add that prefix to requests sent to Claude Platform on AWS.